**Comparison: the customer's view and the industry view in the NBIM webinar**

Two perspectives share the on-demand webinar that Anthropic offers about Norges Bank Investment Management (NBIM), titled "Transforming the world's largest sovereign wealth fund with Agentic AI: NBIM's journey with Anthropic and AWS." One belongs to the customer, NBIM, and the other to Anthropic and AWS.

| | NBIM | Anthropic and AWS |
|---|---|---|
| Role in the webinar | Subject of the real-world customer story | Providers of technical insights |
| Scope | One organization's operations | The financial services industry (FSI) |
| Contribution | Firsthand experience of deploying AI and measuring its impact | What they are seeing in FSI, the urgency around AI, and business impact related to financial services use cases |
| Speakers | Stian Kirkeberg and Regina Jarstein | Jonathan Pelosi and Tanveer Mittal (Anthropic), Ruben Falk (AWS) |

The customer's side concerns a single institution. Anthropic's webinar page presents NBIM as a pioneer in using agentic AI to transform the way it operates, and it invites viewers to learn directly from NBIM's journey.

On the industry side, the frame widens from one fund manager to financial services generally, with Anthropic and AWS reporting their observations of the sector.

Three further elements are promised for the webinar as a whole: market trends shaping the future of AI in financial services, live demonstrations of the technologies involved, and practical frameworks and resources for implementation.